In a `cloud` environment, Anthropic handles execution of the whole prebuilt toolset of Claude Managed Agents, `agent_toolset_20260401`, but in two locations. The file and bash tools operate on the session's container. The web tools, `web_search` and `web_fetch`, run on Anthropic's servers. The other environment type, `self_hosted`, differs for the file and bash tools, which the developer's worker supplies and runs there, and matches `cloud` for the web tools.